**A leftover package in environments upgraded from `anthropic` 0.x**

An upgrade report for a Claude API project moving to the `anthropic` Python SDK 1.x should end with the exact commands still needed to finish. The install or lock command is one of them. A second applies only when relevant, that is, when the project carried a package that the 1.x upgrade drops. The package in question is `httpx-aiohttp`, and the command to list is `pip uninstall httpx-aiohttp`.